**A rollout step that needs an organization owner**

A rollout plan that sets organization-wide values for Claude in Slack includes a manual step. Channels and workspaces can be updated in code with the Claude Tag API, a beta for Claude Enterprise organizations, but the broadest values are changed by an organization owner in claude.ai, for the most part at claude.ai/admin-settings/claude-tag/channels/slack (the **Slack** page). Code channels and channels shared across an Enterprise Grid can add a fourth level. The broadest level is named Slack defaults, and each level is a Claude Tag scope.